**The Connectors menu in Claude for M365**

**Connectors** is a menu option in every Claude for M365 add-in: Claude for Excel, Claude for PowerPoint, Claude for Word, and Claude for Outlook. Selecting it shows the available connectors, which are links to external tools that give Claude context beyond the open file or email. You reach it by clicking the **+** button below the chat input and then selecting **Connectors**.